**Keeping a theme when its sound is rejected**

A Claude Code mod that bundles sound with the rest of its theme risks losing all of it in the Claude Desktop app's Code tab: if the call is refused, for example on a version before v2.1.329, nothing gets set. Keep the non-sound part in its own object, try the full theme, log any error, and fall back:

```javascript
on('session.start', async ($, e, next) => {
  const look = { overrideColorScheme: 'dark' }
  try {
    await $.theme.set({ ...look, sound })
  } catch (error) {
    $.ui.log(error.message)
    await $.theme.set(look)
  }
  return next(e)
})
```

Here `sound` is defined elsewhere in the mod, and the second `$.theme.set` call preserves dark mode.